**Turning unprompted Claude replies on or off in a Slack channel**

A team may want Claude to join in without an @-mention, or may prefer that it answer only when tagged. In Claude Tag this choice can be made for the channel. Open the Configure page from the **Configure** link in the footer of a Claude reply, or by sending `@Claude !configure`, and look for the control named **How Claude participates**. Changing it there requires a sign-in to your Claude organization, and an admin can make the page read-only for members.